A platform engineer at a newsroom software company sets up Claude API environments for each new editorial tool and is tired of clicking through the Claude Console to throttle them one by one. Each environment is a workspace, a division of the organization's API usage. The Rate Limits API lets a script do this work: it reads current rate limits for the organization and its workspaces, and it sets workspace rate limits programmatically.

One behavior matters for the script's checks. When a workspace limit is set higher than the organization's, the API stores the value, yet it enforces whichever of the two is lower. A saved number therefore does not prove that the workspace gets that capacity. The script can read the organization's limits first and compare them with the values it plans to set, flagging any that exceed them.